**Decision guide: handling what is unclear or missing in Claude for Manufacturing setup**

Setup with the `onboarding` skill of the Claude for Manufacturing plugin never blocks, and open items go on a gaps list. The skill gives Claude a specific response for each of these situations.

**A plant drops a batch of documents. Which are read in full?** Only those that route to a setup step. The first pass reads just a header row or a first page to classify each file.

**A dropped file cannot be identified.** Claude adds it to the gaps list by name and asks about it in one line.

**An expected export is absent from the export folder.** Listing it as a gap is not enough. Claude writes an export request specification for that source in the same run. A missing historian or quality export gets one just as an empty folder does. The specification sets out exact fields with types and units, format, naming, landing path, cadence, window and late-record handling, as detailed in `reference/interview.md`.

**One document shows the plant's term for something.** Step 5 maps vocabulary, meaning the plant's own word for each join key and organizational unit, so that every output speaks the plant's language. A single document cannot establish that word, or a capability. Claude needs two consistent sources, and otherwise it asks.

**A file contains a commercial rate.** The rate is handled under Step 10. It is shown once, in the internal rates section of the approval draft, sourced to the file name, and is written only when the user says yes.

**The user defers the report-depth question.** This optional question offers summary-first reports with the detail behind them or full detail. Claude does not ask again, and the default is full detail. When an answer is given, it is stored in the profile for `ncr-writeup` and `root-cause-capa` to read.